Omar writes a Python tool that feeds long oral-history transcripts to Claude for an archive. His code branches on why each response ended and sends anything unrecognized to a generic error log. He would like a dedicated branch for responses that end because the model's context window was exceeded.

The Anthropic Python SDK has a stop reason for that case. A stop reason is the value that reports why a response ended, and version 0.119.0, released on 2026-07-23, added the new value `model_context_window_exceeded`.

Omar upgrades to 0.119.0 or later, since earlier versions predate the addition. He then adds a branch that compares the stop reason with the exact string `model_context_window_exceeded`. In that branch his own code flags the transcript so that an archivist can split it into smaller parts.